On call for a hotel group's internal apps, Yetunde sees that a multi-step Zoom automation was refused permission, but the log doesn't say which call was rejected.

The Zoom plugin's authorization-patterns reference (partner-built `zoom-plugin`, anthropics/knowledge-work-plugins) addresses this in `executeAuthorizedChain`, its example function that runs a list of operations in sequence. Each step `op` runs inside a `try` block. When the API responds with HTTP 403, the function throws a new error that contains the step's name and the API's message, so the failing step is identified. Any other error is rethrown unchanged.

```javascript
try {
  const result = await op.execute(accessToken, results);
  results.push({ name: op.name, success: true, data: result });
} catch (error) {
  // Check if it's an authorization error
  if (error.response?.status === 403) {
    throw new Error(`Authorization failed at step "${op.name}": ${error.response.data.message}`);
  }
  throw error;
}
```

A 403 in a step named `createMeeting` would yield a message beginning `Authorization failed at step "createMeeting":`.